**Q: One of my custom tools takes a long time. I call it inline in the loop that reads my Claude Managed Agents session stream. Should that change with async tools?**

It should. With async tools the agent carries on while calls run, so events can keep arriving during your slow call, and an inline call stops the loop from reading them. Move slow tools into the background, such as a separate thread in Python, and let the loop go straight back to the stream.

That design brings a second job. Tool calls can run at the same time, so guard anything your tools share. If two tools update the same in-memory structure, for instance, protect it with something like a `threading.Lock`.